# `name`, `description` and `metadata` Compared

A memory store, a named container for agent memories, carries three descriptive fields. The `anthropic_beta_memory_store` data source in the Anthropic Terraform provider (public beta) returns all three as read-only attributes. Its documentation gives each one a different purpose and different limits.

| Attribute | Type | Limit | Purpose |
|---|---|---|---|
| `name` | String | 1–255 characters | Human-readable label and basis of the mount-path slug |
| `description` | String | Up to 1,024 characters | Free text about what the store contains |
| `metadata` | Map of String | At most 16 pairs | Key-value pairs for the owner's own use |

The `name` does more than label the store. An attached store is mounted as a directory, and the slug of its mount path under `/mnt/memory/` is derived from the name.

The `description` has the agent as its reader. It is included in the agent's system prompt when the store is attached, so the documentation advises wording it to be useful to the agent. A store with no description returns an empty string for this attribute.

The `metadata` map serves the owner, and the documented example is recording the end user that the store belongs to. Each key is 1 to 64 characters long, and each value is at most 512 characters. It can't be used to narrow a listing, because lists can't be filtered by metadata.

One behavior is common to all three fields. Changing any of them updates the store's `updated_at` timestamp, and archiving the store does too. Changes to the store's memories don't affect that timestamp.